**Steering how many agents a big job uses**

Rashid migrates large data schemas with dynamic workflows in Claude Code. He noticed that his workflows aimed for a modest number of agents, and he wanted to pick the size himself and record the choice in a file.

Claude Code 2.1.219 (July 24, 2026) changed dynamic workflows to default to a medium size guideline, which aims for fewer than 15 agents. The guideline is advisory. Rashid has two ways to change it:

- Open `/config` and use Dynamic workflow size to pick another size or unrestricted.
- Set the `workflowSizeGuideline` key, added in the same release, in any settings file.

The two routes interact. While a settings file sets `workflowSizeGuideline`, the Dynamic workflow size row is hidden in `/config`, which explains why he might not find it there.